**Q: Cursor is Anthropic's own editor, isn't it? I saw it listed next to Devin and a few others on claude.com.**

It isn't. Cursor is an AI-powered code editor built by Anysphere, and it appears on claude.com because the Powered by Claude directory lists businesses that use Claude. Several other coding tools are in the same directory. Devin is an autonomous AI software engineer that can write, run and test code. Factory builds software development agents that automate coding tasks. Augment Code provides AI-powered coding assistance and development tools, with intelligent suggestions and automation. All four carry the directory's Coding tools tag.